**Q: The Dockerfile in the Cookbook's Agent SDK hosting notebook sits in `hosting/`, so I should `cd` in there and build, correct?**

Build from one level up. In the Claude Cookbook's "Hosting your agent" notebook (May 22, 2026), the build context is `claude_agent_sdk/`, not `hosting/`, because the image also needs `research_agent/` and `utils/`. From `claude_agent_sdk/`, point Docker at the Dockerfile with `-f`:

```bash
docker build -f hosting/Dockerfile -t research-agent .
```

The resulting `research-agent` image packages three things: the Python research agent, the Claude Agent SDK, and the Claude Code CLI, which the SDK drives under the hood. That one image serves the Docker, Modal and Kubernetes deployments alike.